Matt Brown, Senior Manager of Influencer Marketing at Zapier, said in Anthropic's customer Q&A that he delegates inbox triage to Claude Cowork, covering classification, drafts, and archiving. He has extended that to multi-step tasks such as validating YouTube descriptions and submitting creator forms. For anyone starting out, Brown's advice was: "stop using it for tasks you can already do in five minutes." He recommended bringing it the messy, technical problems people had been putting off because those problems felt like they needed an engineer.